A developer who has compared many speed-ups for a Claude API workload on an eval needs one place to see each lever (candidate change), what it affects, how it fared and what the numbers were. The measured latency-optimization search supplies this as a five-column grid with a single row for every lever it looked at. From left to right, the columns are `Option`, `What it moves`, `Status`, `Result: seconds, quality, cost` and `Note`. This grid is called the options table.